Crossword constructors using a grid-filling assistant want Claude Sonnet 5.5 to keep building on what it worked out about the northwest corner five messages ago. The developer already returns Claude's thinking blocks, its reasoning from earlier turns, with each request and asks what decides whether they count.

The answer is preserved thinking. On Claude models that run the prefix check, Claude Sonnet 5.5 among them, it determines whether the model can use a thinking block sent back from an earlier turn. A block on these models has up to three ties:

- **Preceding content:** `system`, `tools` and all earlier messages, which the prefix check covers.
- **Model:** each model reads only some other models' blocks.
- **Account:** this applies to blocks from some models, including Claude Sonnet 5.5.

For the crossword tool, that means appending new messages and returning assistant turns exactly as the API produced them.